A contractor building a control room app for a logistics firm has a blank window ready. When a dispatcher starts showing a route map from her desktop, it should appear there. What calls put it on screen?

With the Canvas API of the Zoom Video SDK on Windows, the SDK renders the shared screen directly to a window handle. The Zoom plugin for Claude shows three steps in its Windows guide. First, get the canvas from the share action, the object passed to `onUserShareStatusChanged`, and not from the user, since the user object doesn't give access to the active share stream. Second, check that the canvas isn't null. Third, subscribe.

```cpp
IZoomVideoSDKCanvas* shareCanvas = pShareAction->getShareCanvas();
if (!shareCanvas) {
    return;
}

ZoomVideoSDKErrors ret = shareCanvas->subscribeWithView(
    shareWindow_,
    ZoomVideoSDKVideoAspect_Original
);
```

Here `shareWindow_` is the app's `HWND`. A return value of `ZoomVideoSDKErrors_Success` means the subscription succeeded.